An operations director evaluating tools for her plant asks what happens if a drawing gathered for a quote turns out to carry an export marking. The `supplier-quote-request` skill in the Claude for Manufacturing plugin covers this with the second of its two hard stops, which are conditions that block the work and cannot be argued down to a warning.

The rule on restricted data reads: "ITAR, EAR, export-controlled, or otherwise restricted technical data must not be assembled into an outbound package without an explicit gate." The block applies before assembly. The skill tells Claude to report the finding as blocking, name what was found and where, and route it to the plant's compliance owner. It is a gate because the resulting compliance exposure falls on the plant and is not visible until much later.